**Q: How does datapack-builder decide whether a number gets a dollar sign? Just the row label?**

No, the row label is only one of four cues. The datapack-builder skill in Anthropic's financial-services repository (investment-banking plugin) tells Claude to determine each data point's format from its full context: the tab name, the table title, the column header and the row label. Claude then applies the skill's essential rules, under which money takes a currency format with $, counts such as stores or employees take a number format with no $, and rates take a percentage format. When the format is uncertain, Claude is told to examine the original document that the figure came from. The default is cleaner formatting, which the skill sums up as "less is more".